Lucia is building a catalog of the interactive pieces her newsroom's graphics desk made with Claude. She has a folder of downloaded bundles and has been typing each one's name and date into a spreadsheet by hand.

Each ZIP archive from the Compliance API's Artifact version download (`GET /v1/compliance/apps/code/artifacts/{artifact_id}/versions/{version_id}` with `multi_file_format=zip`) already carries those details in its index, `files.json`. The fields are:

- `artifact_id` and `version_id`, as in the request.
- `title`, the version's title, or the version's ID when no title is kept.
- `created_at`, when the version was published, in RFC 3339 format and UTC, or null when that is not known.
- `files`, the files the archive holds.
- `omitted_files`, the version's files left out.

Her importer should accept a null `created_at`, and should expect that `title` is sometimes just the version ID.